For teams that test web and mobile software and want to plan those tests, run them, debug them and fix them from Claude, the Claude marketplace carries a plugin aimed at that work. It is called BrowserStack, and its marketplace entry is named mcp-browserstack-com. An "Add to Claude" button on that entry starts the process of adding it.